A freelance consultant looks after websites for a dentist, a bakery and a translation agency. Each client measures visitors with something different: one relies on Google's tools, one on Microsoft's, and one on Yandex. Before adding anything to Claude, he wants to know whether his clients' tools are supported.

The Claude marketplace listing for Windsor.ai for Web Analytics answers this with a list. It says the plugin works with GA4 (Google Analytics 4), Search Console, Google Business Profile, Microsoft Clarity, Bing Webmaster Tools, Yandex Metrica and PageSpeed. The consultant checks his clients against it. The dentist's GA4 and Google Business Profile appear, the bakery's Microsoft Clarity and Bing Webmaster Tools appear, and the agency's Yandex Metrica appears as well, so all three fall within what the listing claims.